Natural conversation across regional dialects matters in Korean customer service, where cultural nuance and empathy are essential. Anthropic's case study on SK Telecom says that other AI models generated formal, detached responses, whereas Claude showed the cultural sensitivity such conversations require. SK Telecom's Eric Davis summed up the difference in one line: "Claude is more relatable and creative."